**Finding browser toolset calls in a response**

*Manual loop, browser toolset. How do I tell which content blocks are its calls?*

Filter `response.content` on two conditions: the block's type is `tool_use`, and its `toolset_name` equals the name on your toolset instance. This applies to the beta browser toolset in the Anthropic Python and TypeScript SDKs when you skip the tool runner. `browser` below is your driver instance, and `response` comes from `client.beta.messages.create`.

```python
calls = [
    block
    for block in response.content
    if block.type == "tool_use" and block.toolset_name == browser.toolset_name
]
```

```typescript
const calls = response.content.filter(
  (block): block is Anthropic.Beta.BetaToolUseBlock =>
    block.type === "tool_use" && block.toolset_name === browser.toolsetName
);
```

Watch the casing in TypeScript: the block's field stays `toolset_name`, while the instance's property is `toolsetName`.